**Q: How does a self-hosted Managed Agents server know what a session costs when it enforces a session budget? Our rates differ from list, and we'd like to count running time too.**

Two pricing settings feed the cost calculation on a self-hosted Claude Managed Agents server.

`pricing.models`, available only in the settings file, maps a model ID to `input` and `output` prices in US dollars per million tokens. Its defaults are Anthropic's list prices as of your server's release. Enter your own rates for the models you want to override, and the omitted ones keep their defaults.

`pricing.session_runtime_per_hour` (`CMA_PRICING__SESSION_RUNTIME_PER_HOUR`) is the price in US dollars for each hour that a session runs. It defaults to `"0"`, so set it to count running time. In the settings file, put every price in quotes.